A vendor name ending in "Inc." is not enough reason to drop that vendor from a 1099 list. The recommended handling is a flag for the accountant carrying this note: "Corporations are generally exempt from 1099-NEC requirements, but confirm with your accountant (S-corps and some professional corps are exceptions)." Both the wording and the claim about exceptions come from the gotchas file of tax-season-organizer, a skill in Anthropic's small-business plugin, which gives Claude this instruction.